**How do I tell which organization setting changed in a compliance activity?**

*I just started pulling our activity feed from Anthropic's Compliance API. When an admin changes an org setting, where do I see what changed and what it was before?*

Look for a `ClaudeOrganizationSettingsUpdated` activity in the `data` array returned by `GET /v1/compliance/activities`. That activity carries an `updates` array. Each entry in it has a `type` string naming the organization setting that changed, such as `allowed_invite_domains` or `smart_reports_enabled`.

Entries typically also have `current_value`, the value after the change, and `previous_value`, the value before it. Both fields are optional and nullable, so your parser should accept a missing field or a null. Their shape depends on `type`: a boolean for some settings, and a number, string, array or object for others.